Working alone on a Friday, a developer at a solar-installation company tries to add safeguards to the field-report assistant. He has no rights in the company's cloud account and no admin role for Claude, and he needs to know whom to recruit.

Enterprise Frontier Safeguards (EFS, in beta) on Claude Platform calls for three kinds of people:

- **A cloud admin** runs a setup file from the Claude Console. The file creates the bucket and a key and gives Anthropic access, for Amazon S3 or Google Cloud Storage.
- **An Organization Admin** works in the Claude Console to connect the bucket, turn on EFS for each workspace, and attach any key.
- **Reviewers** at the company review Safety Cases afterward.

The two admins carry out the setup. The reviewers are needed once it's done, because customer-owned storage needs Anthropic Human Review off.